`inference_hooks_circuit_breaker_tripped` marks, in a Claude Enterprise organization's Activity Feed, that the Inference hooks circuit breaker has stopped enforcement after sustained failures of the AI security server. Each trip yields a single activity, however many requests it affects. Nothing is recorded unless the Compliance API is enabled for the organization. A security team or vendor can build an alert on this activity using monitoring that is already in place, for example a SIEM that ingests the feed.